`claude_artifact_sent_to_partner` activities in Anthropic's Compliance API feed (`GET /v1/compliance/activities`) are recorded once per send of a Claude artifact export to a partner application. Each one lands in the artifact owner's organization, with the sending member as the actor. It is recorded whether or not the partner then retrieved the file. The partner's own import of the file is not part of the record, and neither the file's name nor its contents are recorded.